**Questions and answers on the outlook in Anthropic's 2026 Agentic Coding Trends Report**

*How large did Anthropic expect the gains in 2026 to be?*
The report predicted that they would extend far beyond incremental improvements to existing tools or models.

*What change did it expect in the agents themselves?*
Anthropic expected single agents to become coordinated teams of agents. It also said that tasks which took hours or days may be completed with minimal human intervention.

*What does the report say agent coordination is worth to a team?*
Its claim is that features can ship in hours instead of days for teams that master agent coordination across the software development lifecycle.

*Is agentic coding, meaning development in which AI agents do implementation work, presented as something only for engineers?*
It is not. Companies that extend it beyond engineering teams to less technical roles stand to unlock productivity gains across their entire organization, according to the report.

*How are the predicted trends organized?*
There are eight, in three categories. Foundation trends concern how development work happens, which Anthropic believes they will reshape. Capability trends look to expand what agents can accomplish. Impact trends are the ones Anthropic anticipates will affect business outcomes and organizational structures.

*Where does the report think software development is heading?*
It says the patterns emerging in 2026 suggest an evolution toward a model in which AI handles the tactical work of implementation, while human expertise focuses on defining the problems worth solving.